Not every event in a streamed Claude response carries text, so Rust code that only wants the words must pass over the rest. The Claude API Rust SDK has a helper on the event for this purpose. Paired with `if let Some(text)`, it lets through the events holding a text delta (a fragment of the streamed text) and ignores the others. The helper is `event.text_delta()`.

```rust
if let Some(text) = event.text_delta() {
    // reached only for events with a text delta
    print!("{text}");
}
```